A restaurant-reservation concierge was meant to propose a table and let the diner decide. In its first trial, the agent ran a shell command that sent the booking request outright, and no confirmation step ever appeared.

That is the default in Claude Managed Agents (beta). A permission policy decides whether a tool call needs approval, and the agent toolset's default policy is `always_allow`. Commands in the `bash` tool therefore run without approval, and nothing pauses the requests they send to external sites.

This concierge uses `unrestricted` networking, because it can't list every restaurant's site in advance, so `bash` can reach any host outside a general safety blocklist. Two mitigations are worth considering in that mode. One is setting the `bash` tool's permission policy to `always_ask` or `auto`. The other is watching the session's events to see what the agent is doing.